In a quiz maker for teachers, Claude builds a forty-question test by calling a tool that the developer defined, passing all the questions as the tool's input. The teacher's preview pane stays empty until that whole input has been written, and a fake progress bar hides the delay.

Eager input streaming on the Claude API, documented as fine-grained tool streaming, addresses this. It applies to user-defined tools and lets the application show a long input while the model is still writing it, so questions can appear in the preview as they are composed.

The input can arrive as invalid JSON, so the application has to deal with that case before it runs the tool that saves the quiz. Anything shown early should also be limited to actions that can be undone, which a preview satisfies. Parameters and availability are in the fine-grained tool streaming documentation.